**Q: My tools are tiny. One gets the date, one adds time to a date, one makes a reminder. Is that too basic to build a useful agent on the Claude API?**

Small tools are fine. The real power of an agent, where Claude gets a goal and tools and chooses its own steps, lies in combining simple tools in unexpected ways. Each tool may look trivial alone, but Claude can chain them, calling one after another, to handle surprisingly complex requests.

Take `get_current_datetime`, `add_duration_to_datetime` and `set_reminder`. None of them answers "What day of the week is it in 11 days?" directly, yet Claude can call the first and then the second to get there. A gym reminder for next Wednesday might use all three in sequence.